Priya designs onboarding screens on her team's shared online whiteboard, and she spends Friday afternoons retyping what is drawn there so that her coding assistant can work from it. She wants the assistant to look at the whiteboard itself.

The Miro plugin, listed in the Claude plugin marketplace, does this for teams that use Miro. It connects Claude Code directly to a user's Miro boards, and its listing describes the access as secure. Once connected, Claude can read board context, create new boards, generate diagrams, docs and tables, and turn designs into code, all from Claude Code. For Priya, that means the onboarding screens stay on the Miro board while Claude Code reads them there. She connects her Miro workspace, shares the board's URL and describes what she needs.